The cut point in keep-tail compaction, a Claude Messages API beta, divides a history in two: messages before it are summarized, and messages from it on are kept word for word. On a model with preserved thinking, when you send thinking blocks back, one condition for kept thinking limits where this cut can fall. A cut between an `assistant` reply and the next `user` message satisfies it. This Python split does so when each turn in `history` is one `user` message plus one `assistant` reply:

```python
KEEP_TURNS = 2
split = -2 * KEEP_TURNS
older, recent = history[:split], history[split:]
```